**We run three things on Claude Opus 4.8: contract-style analysis, bulk summaries on a tight budget, and a quick tagging step. None are coding agents. How do the levels under `xhigh` map to these?**

The effort parameter has three levels below `xhigh`, and your workloads line up with them well.

For the analysis, use `high`. It balances token usage with intelligence and is the minimum for most intelligence-sensitive work.

The bulk summaries suit `medium`, which is meant for cost-sensitive cases: it reduces token usage, and you give up some intelligence in return.

The tagging step is a candidate for `low`. Keep that level for short, scoped tasks and for latency-sensitive workloads that aren't intelligence-sensitive. On moderately complex tasks, Claude Opus 4.8 at `low` has some risk of under-thinking.